`thinking` and top-level `effort` are Claude API request parameters whose change between requests should be treated as starting the prompt cache over. Three more parameter changes also break the cache mid-task: setting or changing a structured-output format, switching `speed`, and changing a task budget. One case that resembles a change is safe. Sending `effort` explicitly with the model's default value is the same as omitting the parameter, so moving between those two forms keeps the cached prefix.